**An existing agreement, a new model, and three carve-outs**

Holding a zero data retention arrangement already is no guarantee that Claude Opus 5.6 can be used under it; some organizations are eligible and others aren't. Even a confirmed organization may find that requests under the Cyber Verification Program aren't included. Two kinds of traffic sit outside this eligibility process altogether: apps that use App Attest, and requests that use Enterprise Frontier Safeguards (EFS). The arrangement these points concern is legacy zero data retention, known as Legacy ZDR.